**Which Bundle went to which channel**

Answering "what Bundle was attached here, and when was it taken off?" from the Activity Feed takes two fields. The Claude Tag Bundle's `id` is in `profile_id`, and the agent ID of the Slack channel or workspace is in `scope_id`. Detaching is reported by `ccr_agent_proxy_profile_unbound` and attaching by `ccr_agent_proxy_profile_bound`. When the beta, Enterprise-only Claude Tag API does the attaching, expect that one event and no companion.